**Keeping one checkpoint in unattended tasks**

A research lab lets its staff run long tasks with approvals switched off. Priya, who manages the lab's software, wants a scientist to confirm which documents Claude opens from the lab's notebook server, because old drafts sit beside current protocols.

In Claude Desktop on 3P, version 20.24353.0 or later, Claude can list and read the resources, such as documents, that a managed MCP server offers. It normally asks first, but in tasks running in **Skip all approvals** mode (bypass permissions mode) it lists and reads them without asking. Priya changes that in the server's `managedMcpServers` entry, where only the wildcard covers resources:

```json
"toolPolicy": { "*": "ask" }
```

Claude then asks before listing or reading resources in those tasks too. The setting has a side effect: Claude also asks before every call to any tool on that server that has no entry of its own.